Half an hour before a client call, a freelance marketing consultant wonders whether linking Claude to one of her work apps is worth attempting now or will eat up the time she has left. Anthropic's October 31, 2025 article on the Model Context Protocol (MCP) says that each Claude Connector takes just a few seconds to configure before it becomes part of Claude's working context. A Connector is a pre-built MCP server, a link through which an application such as Canva or Hubspot makes its tools and data available to Claude. To set one up, she opens Claude, browses the available connectors, clicks to add the one she wants, and authenticates. After that, Claude can work with the app's data without her copying and pasting it across tabs.